For a sailing club's race-route planner, a volunteer developer has two designs on paper: one built on Claude Managed Agents and one on the Messages API. Skippers want a one-line note of what Claude is working on while it reasons.

That note is a thinking title, a beta feature that only the Messages API offers. A Managed Agents agent has no `thinking` field, so it has no display setting, and its progress is followed through session events instead. On the Messages API, the developer streams the request, sets `thinking.display` to `"titles"`, and sends the beta. With the Python SDK:

```python
client = anthropic.Anthropic()

with client.beta.messages.stream(
    model="claude-opus-5-6",
    max_tokens=16000,
    betas=["thinking-display-titles-2026-12-01"],
    thinking={"type": "adaptive", "display": "titles"},
    messages=[{"role": "user", "content": "Plan a three-leg coastal race route."}],
) as stream:
    for event in stream:
        match event.type:
            case "thinking":
                print(event.thinking, end="", flush=True)
            case "text":
                print(event.text, end="", flush=True)
```

If the request doesn't stream, the API treats `"titles"` as `"omitted"`.